**Context footprint of Agent Skills**

Agent Skills keep a small context footprint even when an agent has many of them on hand. The reason is that a skill's full `SKILL.md` instructions load only when a task calls for them. Until then, the agent holds just the name and description of each skill, which it loaded at startup as part of the staged loading process called progressive disclosure.